**A clean startup doesn't prove your sign-in setup is safe**

Suppose you upgrade self-hosted Claude Managed Agents from 0.17.0 or earlier, your users sign in with Google, and the server boots without complaint. Strangers may still get in, because the startup check catches only part of the unsafe configurations. Google, like GitHub Actions, gives every customer the same `issuer_url`, so a valid token doesn't show that its holder belongs to your organization. What shuts them out is your set of `roles` entries. Rework the provider's issuer entry according to the rules for providers shared with other organizations.